Latency-sensitive applications built on the Claude API have a weak spot: the opening interaction may arrive when nothing is cached yet, so it pays the cache-miss penalty and time-to-first-token (TTFT) is longer. That penalty can be reduced by getting the system prompt or tool definitions into the prompt cache ahead of time. The application sends a Messages API request with `max_tokens` set to `0` and a `cache_control` breakpoint on the shared content, before real traffic starts. This technique is called cache pre-warming.